**User profiles, connections and link status in Claude Platform OAuth**

Linked billing in Claude Platform OAuth rests on two records. The first is the user profile, with an ID that begins `uprof_`. The app owner creates one in its own organization for each customer it wants to link. The second is the connection, identified by a `connection_id` that begins `ocon_`. Linking creates the connection, and the connection is what ties the customer's Claude organization to the user profile.

The state of that tie appears in two places under two vocabularies. The Claude Console's User profiles page uses labels, and the response of `GET /v1/user_profiles/{id}` carries the field `connection_status.type`:

| API value | Console label | State of the profile |
| --- | --- | --- |
| `connected` | Linked | A connection to the app is active |
| `disconnected` | Unlinked | It was linked, and its connections have ended |
| `not_connected` | Not linked | It has never been linked to the app |

In the Console, only members with the Admin role see the three labels and the **Unlink** action.

Whatever the status, the API response also contains `oauth_connections.data`, a list of the profile's connections to the app. The list holds at most 100 entries, and `truncated` is set when it might be incomplete.

All of this is part of a Beta Service. Claude Platform OAuth is prerelease software, its endpoints, parameters and behavior can change during the beta, and it might not be suitable for production use.